Before any social post design is generated in Canva, the business owner gets one final look at a table showing that each template slot has content and each image has a confirmed `asset.id`, Canva's identifier for an uploaded photo. Claude is instructed to assemble this manifest of needed versus available material for every calendar row marked `Canva (social)`. Email rows are left out of the step altogether. This work is the asset inventory, Stage 2 of canva-creator, a campaign skill in Anthropic's small-business plugin.